During a messaging workshop at an industrial sensor maker, someone asks why finance managers and plant engineers each chose the product. The room offers guesses, and Yuki, the marketing lead, realises that nobody has spoken with a buyer about it in a long while.

The `customer-interviews` skill in the Kowalah plugin, listed in the Claude marketplace, opens with that same challenge: "When did we last talk to customers about why they bought?" It helps run, improve or set up a standing programme of customer interviews, meaning an ongoing practice instead of a single round. The interviews are organised by persona, that is, by type of customer, so Yuki's finance managers and engineers could be treated separately. According to the skill's description, the programme covers why people buy, expand, renew and leave.